**Pasting a thread link to Claude Tag**

A pasted thread link hands Claude Tag a Slack discussion that is too long to forward. Claude does its work in the thread where the link was pasted, not in the thread the link points to. Two things follow: Claude uses the connections of the channel where the link was pasted, and that same channel can see the result. Claude must be a member of a public channel to read a thread linked from it, and it reads a private channel's threads only from inside that channel.